**Mixed user IDs in one Managed Agents turn**

When messages with different user IDs end up in the same Managed Agents turn, the OpenTelemetry span for that turn carries no user ID. Spans nested under the turn lose it as well, from the point after the differing message. Only a turn whose messages all share one ID gets the attribute. The attribute in question is `user.id`, on the Claude API's `anthropic.session.turn` span.